# Four mistaken beliefs about Claude API data eligibility

ZDR below stands for zero data retention, in its Legacy version and the beta Enterprise Frontier Safeguards version (EFS ZDR). HIPAA readiness is the arrangement for handling protected health information with safeguards.

**"Everything sent to `/v1/messages` has the same eligibility."**
Standard Messages API calls qualify for ZDR and HIPAA readiness, as do fine-grained tool streaming and the 1M token context window. Features added to a request on that endpoint are rated individually, and some qualify for neither arrangement.

**"Running commands with `bash` is equivalent to using `code_execution`."**
The two are rated differently. The bash tool and the text editor tool (`text_editor`) run client-side in your environment and qualify for both arrangements. So does the memory tool (`memory`), whose storage is client-side with retention that you control. The code execution tool qualifies for neither, and its container data is kept for up to 30 days.

**"Legacy ZDR stops me from calling an ineligible feature."**
The request proceeds unless that feature's eligibility entry says it is blocked. Batch jobs, uploaded files and persistent code execution containers have to be stored, so that data leaves Legacy ZDR and follows the feature's documented retention policy. Deletion options are a conversation with your Anthropic account representative.

**"One organization can host HIPAA and non-HIPAA projects side by side."**
Enforcement of HIPAA readiness happens at the organization level, and non-HIPAA workloads there might receive `400` errors. Those workloads belong in an organization of their own.